# How to Review a Zoom Phone Configuration with Read Scopes

These steps move from one user's setup outward to the account. They follow the Classic OAuth Scopes reference in the Zoom plugin of Anthropic's knowledge-work-plugins repository, which lists the APIs associated with each OAuth scope, a named permission for a Zoom app.

1. **Start with the user.** Under `phone:read`, call Get a user's profile and Get a user's profile settings. Line keys come from Get device line keys information and Get line key position and settings information. Finish with List audio items, Get an audio item, List an extension's inbound block rules and List users' phone numbers for a customized outbound caller ID.

2. **Move to equipment.** From here on, the APIs are listed under `phone:read:admin`. Use List devices, Get device details and List Smartphones, then read provision templates and firmware update rules. List updatable firmwares and List activation codes complete the provisioning picture. Include common areas and their settings, Zoom Rooms under a Zoom Phone license, and Zoom Rooms without Zoom Phone assignment.

3. **Trace call routing.** For call queues, read the list, details, members and recordings. For auto receptionists, read the list, details, policy and IVR. Then check shared line groups, shared line appearances, call pickup groups, monitoring groups, call handling settings and directory backup routing rules.

4. **Check outbound calling at four levels.** The account, site, common area and user levels each have one API for outbound calling countries and regions and another for outbound calling exception rules.

5. **Read the policies.** Get account policy details, Get group policy details and Get user policy details are all under `phone:read:admin`.